`team_chat:write:custom_emoji`, `team_chat:delete:custom_emoji` and `team_chat:read:list_custom_emojis` are the three granular OAuth scopes for custom emoji in Zoom Team Chat. They correspond, in order, to the endpoints Add a custom emoji, Delete a custom emoji and List custom emojis. Every one is also available with an `:admin` suffix, such as `team_chat:write:custom_emoji:admin`. The Chat Emoji table in `granular-scopes.md`, a file of the Zoom plugin in Anthropic's `knowledge-work-plugins` repository, records these pairings.